"Now working on: wrph_01Kd3a1f3" is what a solar installer's customers see while an agent reviews permit packets. The developer wants readable step names.

In Claude Managed Agents (beta), a workflow run (one execution of a program the agent wrote) reports its stages with phase events. These carry `workflow_run_id` and name the phase only by `workflow_run_phase_id`:

```json
{
  "type": "workflow_run.phase_started",
  "id": "sevt_01def...",
  "workflow_run_id": "wrun_01J8XkN5uT3vHpLqRfWdY2",
  "workflow_run_phase_id": "wrph_01Kd3a1f3",
  "processed_at": "2026-10-09T14:01:46Z"
}
```

The readable name lives in the `phases` list of the run's earlier `workflow_run.created` event. The app saves that list and matches `workflow_run_phase_id` against each entry's `id`. The value is an `id` in `phases`, but the API doesn't guarantee it, so the lookup needs a fallback such as a generic "Working" label.